`IBOAssistant` is the interface of the Assistant role for breakout rooms in the Zoom Windows Meeting SDK. According to the breakout rooms example in the Zoom plugin for Claude, co-hosts typically get this role. It allows joining any breakout room by passing the room's ID to `JoinBO(roomId)` and leaving the current room with `LeaveBO()`. Each method returns a bool indicating success.

```cpp
void JoinAnyRoom(IBOAssistant* assistant, const zchar_t* roomId) {
    if (!assistant) return;

    bool success = assistant->JoinBO(roomId);
    std::cout << "[BO] Join room: " << (success ? "OK" : "FAILED") << std::endl;
}
```